# Code review: four defects in a TypeScript computer toolset driver

The class under review extends `BetaAbstractComputerToolset20260801`, the beta base class in the Anthropic TypeScript SDK for serving `computer_toolset_20260801` desktop tools. It drives a kiosk app with one text field, which it clicks before typing.

```ts
protected screenshot = async () => ({ data: await this.backend.pngBase64() });

protected override async left_click(ctx: BetaToolsetCallContext, input: BetaComputerLeftClickInput) {
  input.coordinate[0] *= this.scale;
  input.coordinate[1] *= this.scale;
  await this.backend.click(input.coordinate, input.text);
}

protected override async type_(ctx: BetaToolsetCallContext, input: BetaComputerTypeInput) {
  await this.toolResult({ type: 'tool_use', id: 'toolu_1', toolset_name: 'computer',
    name: 'left_click', input: { coordinate: [640, 360] } });
  await this.backend.type(input.text);
}

override async close() {
  await this.backend.close();
  await super.close();
}
```

**`screenshot` is an arrow-function field.** A tool written this way compiles, yet the SDK doesn't detect it. The API receives `screenshot` as `enabled: false`, exactly as it does for a tool with no override. Rewrite it as `protected override async screenshot() { ... }`.

**`left_click` mutates its input.** Scaling is correct in principle: the model sends coordinates in pixels of the full screenshot, not of the display or of a `zoom` image, and the driver must convert them to display pixels. The arrays in `input`, however, are shared with the message history. Build a new array, as in `input.coordinate.map((v) => v * this.scale)`. The driver must also keep the capture size fixed for the session, and a `cursor_position` tool, if added, has to report in screenshot pixels.

**`type_` calls `toolResult` from inside a tool.** That call would wait on itself, and so would `run`. Invoke the sibling method directly: `await this.left_click(ctx, { coordinate: [640, 360] })`.

**`close()` runs in the wrong order.** `super.close()` waits for calls in flight, so it must come first. Swap the two lines so that the backend closes last.